**Privacy, trust and safety in one customer's choice of Claude**

Data privacy and user protections were areas where Anthropic's commitment impressed one of its Claude Enterprise customers. The customer also agreed with Anthropic's focus on alignment, trust and safety, which its product lead for AI and ML tech said "felt incredibly aligned and ready for business at scale." The speaker was Taylor McCaslin and the customer was GitLab, as recorded in Anthropic's case study.